Asking "is this code safe?" or saying "review this before I merge" matches the trigger phrases of one skill in the Engineering plugin from Anthropic's knowledge-work-plugins repository. So does sharing a pull request URL or a diff, or checking a change for injection risks, N+1 queries, error handling gaps or missing edge cases. According to its own description, all of these situations call up the skill named code-review.